`client.messages.create` with `max_tokens=0` is how the Python SDK pre-warms the Claude prompt cache, writing the shared prefix before real requests arrive. This call targets Claude Opus 5.6 and marks the system prompt, held in `SYSTEM_PROMPT`, with `cache_control`. The `thinking` and `effort` values shown are examples; send the same settings as the real traffic.

```python
client.messages.create(
    model="claude-opus-5-6",
    max_tokens=0,
    thinking={"type": "adaptive"},
    output_config={"effort": "high"},
    system=[{
        "type": "text",
        "text": SYSTEM_PROMPT,
        "cache_control": {"type": "ephemeral"},
    }],
    messages=[{"role": "user", "content": "warmup"}],
)
```